**Q: My script reads a Notion page's blocks, but everything nested under toggles and bullets is missing. What am I doing wrong? I also need to add new blocks to the page.**

`GET /blocks/{id}/children` lists only the direct children of a block. The notion-api skill in anthropics/claude-tag-plugins says to recurse: for every block returned with `has_children: true`, call the endpoint again on that block. Its parameters are `start_cursor` and `page_size`, with `page_size` at most 100.

Adding content uses `PATCH /blocks/{id}/children`, which appends blocks to the end. The maximum is 100 blocks, and the body has an optional `after` field holding a block ID:

```
{children: [...], after?: "BLOCK_ID"}
```